*Compiler says `undefined: approve`. I pasted a Claude Managed Agents streaming loop into my Go project and can't work out which package to import for it.*

There's nothing to import, because `approve` is yours to write. It takes the streamed event for a paused tool call and reports whether the call may run. The signature is `approve(e anthropic.BetaManagedAgentsStreamSessionEventsUnion) bool`, and the body either asks a person or applies your application's own rule. When the program runs unattended, it denies. A terminal version, where `interactive` is your own flag:

```go
func approve(e anthropic.BetaManagedAgentsStreamSessionEventsUnion) bool {
    if !interactive {
        return false // unattended: deny
    }
    fmt.Printf("Allow tool call %s? [y/N] ", e.ID)
    var answer string
    fmt.Scanln(&answer)
    return answer == "y"
}
```

The loop calls it as `approve(current)` with the value from `stream.Current()`.